Two similar strings sit in the notes of a developer automating feeding schedules for a public aquarium, who wants Claude to revise the schedule files. Which one identifies the version of the file-editing ability in the request?

For the text editor tool on the Claude Messages API, the `type` field is `text_editor_20250728` for Claude 4 and later models. The other string, `str_replace_based_edit_tool`, belongs in `name`. A Python SDK request with `claude-opus-5-6` uses both:

```python
import anthropic

client = anthropic.Anthropic()

response = client.messages.create(
    model="claude-opus-5-6",
    max_tokens=1024,
    tools=[{"type": "text_editor_20250728", "name": "str_replace_based_edit_tool"}],
    messages=[
        {"role": "user", "content": "Move the otter feeding in schedule.txt to 10:30."}
    ],
)
```

No input schema accompanies the `text_editor_20250728` definition, because the schema is built into the model.